**Q: Claude Tag is investigating a bug in one thread. I posted a new detail about the bug elsewhere in the channel and got total silence. Was it ignored?**

Silence is expected in this case. Under the default **Respond automatically** option, when a channel message adds to something Claude Tag is already working on in another thread, such as a new detail about a bug it's investigating, Claude passes the message to that working session instead of replying.

Claude posts nothing in the channel when it makes this hand-off, so your message won't get a reply where you wrote it. Check the thread where the work is happening. Claude reports there anything that the new information changes.